**Two join mistakes when matching Security posture data**

Joining on same-named fields fails: an Activity Feed activity's `organization_id` begins with `org_`, while the Security posture response's `organization_id` corresponds to the activity's `organization_uuid`. String comparison of timestamps is the other mistake. When the Compliance API response includes an attestation, the `created_at` of the latest `attested`, `changed`, or `renewed` activity should be the same moment as `attestation.attested_at`, so compare them as times. For the control itself, match `control` to `controls[].id`, treating `mdm_cowork_required_organization` as `mdm_chat_required_organization`.